**Q: I've used enough legal tooling to expect a pile of "also consult..." referrals at the bottom. My understanding is that the privacy-legal triage only refers you to product counsel when there's actually a feature or launch involved. Is that so?**

That's right. The use-case-triage skill in Anthropic's claude-for-legal repository has Claude suggest looping in product counsel when the activity is a new product feature or launch. The suggested command is `/product-legal:launch-review`, which the skill says will detect the privacy component and route to the privacy-legal plugin. There is one other cross-plugin handoff, to AI governance, for AI systems that make or influence decisions about individuals. The skill tells Claude to flag only the handoffs that are actually relevant and not to append both as boilerplate.